**Getting Fable 5 instead of Fable 5.2 on Claude apps gateway**

In a Claude apps gateway session, asking Claude Code for `fable` gives Fable 5. To run Fable 5.2 there, use its model ID:

```text
/model claude-fable-5-2
```

Everywhere else, `/model fable` or `claude --model fable` is the way to reach Fable 5.2. Either route needs Claude Code v2.1.321 or later, so run `claude update` if your version is older.